**The founder told me over chat roughly what we pay monthly for the Claude API. Since that's real money, my savings estimates count as measured dollars now, correct?**

No. A monthly total that someone reports, without usage and cost reports behind it, lands you in the same tier as app-side `usage` logs. State each lever's ceiling (its maximum possible saving) as a percentage of the current bill. You can add dollars, but only in parentheses, in this form: "(~ $Y at your reported $X/mo)". The percentage is what you are claiming. The dollar amount is the founder's own arithmetic, their total multiplied by your percentage. Dollar ranges labeled `measured` are reserved for analyses built on usage and cost reports.